**Comparison: Team Sizes Stated by Claude Service Partners**

Several firms on the Service partners page of the Claude marketplace state their size in their listings. The table sets five of them side by side, drawn from the Global Premier, Preferred and Select tiers. All figures are the firms' own.

| Partner | Tier | Stated team | Other stated figures |
|---|---|---|---|
| Accenture | Global Premier | 779,000 people | None |
| Capgemini | Global Premier | 420,000 team members | 50+ countries, nearly 60 years' heritage |
| CI&T | Preferred | 8,000+ employees | 30+ years, 25+ countries, 100+ major companies served |
| Bounteous | Preferred | More than 5,000 team members | None |
| 10Clouds Financial Institutions | Select | 100+ AI, banking and technology experts | None |

The firms differ in focus as well. Accenture describes professional services in strategy, consulting, technology and operations that help enterprises reinvent with AI, cloud and digital technologies. Capgemini calls itself an AI-powered business and technology transformation partner whose services span strategy, technology, design, engineering and operations. Bounteous identifies as a global AI services firm.

10Clouds Financial Institutions names specific client types. It says it helps financial institutions and e-commerce organizations put Claude-powered solutions into production, including AI agents, AI workflows and agentic commerce, by means of its proprietary AIConsole platform.

Some listings give no headcount at all. Entelect, a Preferred partner, describes its work without one. It helps CIOs (chief information officers) and technology leaders establish the strategy, governance and implementation of AI applied engineering within their teams.